An internal code-review tool keeps a small list of models for which it strips sampling settings before calling the Claude API. The rule reads the version number and strips them for "4.7 and up." When a developer points the tool at Claude Mythos Preview, the name has no such number, the custom `temperature` goes through, and a 400 error comes back.

Claude Mythos Preview belongs in the same group as Claude 4.7 and later models. On API versions older than `2026-10-21`, all of them return a 400 error when `temperature`, `top_p` or `top_k` is set to a non-default value. An older API version therefore offers no shelter for this model.

The developer can add Claude Mythos Preview to the list, or simply omit the three parameters everywhere and steer the review style with prompting. The second route also suits version `2026-10-21`, which removed them.